At a logistics company on Claude Enterprise, systems administrator Priya wants to bring staff members' personal Claude accounts into the company workspace next month. She configured single sign-on (SSO) a while ago but never made it mandatory, and she wonders whether that is enough to begin.

It isn't. The feature she needs, domain claiming, is available on Enterprise plans only and requires all four of these first:

1. Restrict organization creation on the verified domain.
2. Complete domain verification (DNS).
3. Enforce SSO. It must be actively enforced, not just configured.
4. Enable JIT (just-in-time) provisioning or SCIM.

The prerequisites exist to keep people from being locked out of Claude during migration, since enforced SSO and active provisioning give people on the domain a path to sign in after their accounts are migrated. Priya has to enforce SSO and confirm the other three items before she enables domain claiming.